# Worked example: an activity feed built from TypeScript Agent SDK hook inputs

A developer wants one line of text for each of four hook events in the TypeScript Agent SDK: a model change, a message display, a completed task and an elicitation result.

```typescript
function feedLine(
  input:
    | PostModelSwitchHookInput
    | MessageDisplayHookInput
    | TaskCompletedHookInput
    | ElicitationResultHookInput
): string {
  switch (input.hook_event_name) {
    case "PostModelSwitch":
      return `${input.from_model} -> ${input.to_model} via ${input.source}`;
    case "MessageDisplay":
      return `${input.message_id}#${input.index} final=${input.final}: ${input.delta}`;
    case "TaskCompleted":
      return `${input.task_id}: ${input.task_subject}`;
    case "ElicitationResult":
      return `${input.mcp_server_name}: ${input.action}`;
  }
}
```

The first branch handles the hook that fires after the session's model changes. Its `source` can be `"command"`, `"picker"` or `"sdk"`, as on `PreModelSwitchHookInput`, and also `"auto"` or `"resume"`. A more detailed line could draw on `requested_model` (`string | null`), `context_tokens`, `prompt_cache_warm`, `cache_ttl` (`"5m"` or `"1h"`), `estimated_cache_write_usd` and `pricing` (`"configured"`, `"catalog"` or `"default"`).

In the second branch, `message_id` and `delta` are strings, `index` is a number and `final` is a boolean. The fifth field, the string `turn_id`, goes unused here.

The third branch prints the two required task fields. `TaskCreatedHookInput` has the same fields, so this line would suit `"TaskCreated"` too. The optional `task_description` and `teammate_name` are skipped, and so is the optional `team_name`, which carries the session-derived team name, has been deprecated since v2.1.178 and will be removed.

The last branch prints `"accept"`, `"decline"` or `"cancel"`. That input's `elicitation_id`, `mode` (`"form"` or `"url"`) and `content` are optional, so the line leaves them out.